Generating shareable clips, browsing them and downloading them are supported in Claude by a group of four tools. A clips project is started with `create_user_clips_project`, inspected with `get_user_clips_project_details` and listed with `list_user_clips_projects`, as the names indicate, while `create_user_clip_download` relates to downloading a clip. This group ships with Restream, the live streaming plugin found in the Claude marketplace.